**I'm an Owner of our Claude Enterprise organization. A developer reports `Claude Code access has not been granted for this account` at sign-in. What do I change?**

The developer's role is set to Custom, and none of the custom roles on their groups grants Claude Code. As an Owner, you manage roles in the organization's role settings at claude.ai/admin-settings/roles, and you have two ways to fix it:

- Assign a custom role that grants Claude Code access to one of the developer's groups.
- Change the developer's role from Custom to a standard role such as User.

Either option works. Once you've made the change, the developer needs to run `claude` and log in again. They can't resolve the error from within Claude Code themselves.